**The knowledge wiki pattern in Claude Managed Agents**

An agent that searches documents repeats its work, because every question starts from scratch. Some facts also lie between documents and appear in no single passage. The README of the knowledge-wiki quickstart gives these two problems as the reason for its design. The quickstart, titled "Knowledge wiki with a dynamic workflow", is in `managed-agents/knowledge-wiki` of the anthropics/claude-quickstarts GitHub repository. It is a tutorial for developers whose agents answer repeated questions over a slow-changing set of documents.

Its approach is to read the corpus once and write the result into a knowledge wiki, which is plain markdown kept in a Claude Managed Agents memory store. Later questions are answered from the wiki. The wiki is meant for agentic retrieval that keeps its sources and its conflicts, so three properties hold:

- Provenance sits on every fact.
- Conflicts between documents stay conflicts.
- Superseded figures stay superseded.

**Building.** The whole build is one Managed Agents session running one dynamic workflow, and a single message describes that workflow. Each batch of documents goes to an extractor. The extractors flag gaps, and a resolver then works the top ones. Consolidation comes last and has two roles: analyzers check what was filed against the documents, and an organizer tidies the whole wiki.

**Asking.** Once the wiki exists, agents mount it read-only. Each question gets its own session, and the agent cites every fact in its answer.